Nobody at the helpdesk software company remembers which build of the access-record checker went onto the cron server. It matters, because the format of log entries can change.

`axt-verify` is Anthropic's open-source verifier for the Access Transparency transparency log (beta). Log entries, called leaves, follow a leaf version, which is a fixed set of fields. Each release rebuilds only the versions defined when it was released:

| Leaf version | Releases that rebuild it |
| --- | --- |
| `0x01` | Every release |
| `0x02` | `v0.2.0` and later |

Print the installed release:

```bash
axt-verify version
```

Anything before `v0.2.0` cannot rebuild `0x02`. Assume your log can start writing a new leaf version at any time once a release that rebuilds it is published, so install that release as soon as it is published.